The `CRAWL.md` file in the fraud-detection skill of Anthropic's healthcare plugin tells Claude what to look for when identifying policy and billing-guideline documents on a state Medicaid index page. The labels it names are "Provider Manual", "Policy Guidelines", "Billing Guidelines", "Coverage Policy", "Clinical Coverage" and "Provider Handbook". Per-specialty PDFs are also on its list.